**What does `spend_limits_admin_api_writes_not_enabled` mean?**

*So I tried deleting a spend limit with our Admin API credential and got a 403 with `spend_limits_admin_api_writes_not_enabled`. I figure I typed the limit's ID wrong?*

That code points to your organization's access rather than to the ID. When the Claude API's beta Delete Spend Limit endpoint (`DELETE /v1/organizations/spend_limits/{spend_limit_id}`) returns `spend_limits_admin_api_writes_not_enabled` with HTTP status 403, it means the organization cannot retrieve, set or delete spend limits with an Admin API credential.

Although the code's name mentions writes, the restriction covers retrieving spend limits too, along with setting and deleting them. You'll find the code as the value of `error.details.error_code` in the response body.